A rejected summarization request in an agent loop is worth checking against the final assistant turn. Say Claude asked to run a database query and the harness requested a summary before returning the rows. The Claude API refuses the request, since that turn still awaits its tool result. Delivering every pending result beforehand avoids this rejection. The rule belongs to on-demand compaction, the beta `compact-2026-09-04` feature requested through the `compaction` field.